An aquarium's ticketing team keeps one agent on `claude-haiku-4-5-20251001` and is trying another on `claude-opus-5-6`. Both should call a feeding-schedule lookup hosted on the aquarium's own servers, and the team needs to confirm that neither model rules this out.

Both work with custom tools (tools your own code runs) in Claude Managed Agents self-hosted sandboxes, a beta feature on the Claude API and Claude Platform on AWS. The supported models are:

- Fable: `claude-fable-5-2`, `claude-fable-5-1`, `claude-fable-5`
- Mythos: `claude-mythos-5-2`, `claude-mythos-5-1`, `claude-mythos-5`, `claude-mythos-preview`
- Opus: `claude-opus-5-6`, `claude-opus-5-5`, `claude-opus-5`, `claude-opus-4-8`, `claude-opus-4-7`, `claude-opus-4-6`, `claude-opus-4-5-20251101`
- Sonnet: `claude-sonnet-5-6`, `claude-sonnet-5-5`, `claude-sonnet-5`, `claude-sonnet-4-6`
- Haiku: `claude-haiku-5-5`, `claude-haiku-4-5-20251001`

Two of these IDs end in a date, `claude-opus-4-5-20251101` and `claude-haiku-4-5-20251001`, so copy them in full.